**Q: How can I tell if Kemory is really working?**

Run the `/status` command that comes with the Kemory Plugin, the Claude marketplace plugin for persistent cross-session memory:

```
/status
```

The listing says this command checks "whether Kemory is actually working." It covers your credentials, API reachability (whether the API can be reached), and the settings for capture and for context injection. The capture setting is useful to see because session capture in the Kemory Plugin is opt-in. The plugin's other command, `/login`, handles signing in to Kemory in the browser.